**Responding to `Cross-session message was dropped at the recipient session's inbox`**

This Claude Code report means another of your sessions on the machine discarded a message Claude sent it. Treat the dropped content as never seen by the recipient. Claude Code gives Claude that same assumption and instructs it to put whatever still matters into one later message, not to resend immediately. If your sessions exchange frequent updates, ask Claude for fewer and larger messages, such as a single report once a session completes its work.